**The 200 response of Create Action URL**

Create Action URL, in the Claude API's beta user profiles API, answers a successful request with status 200 and a JSON object. The example response has three fields: `expires_at` is a timestamp, `type` is set to `"user_profile_action_url"`, and `url` is the link itself.

```json
{
  "expires_at": "2026-03-15T10:15:00Z",
  "type": "user_profile_action_url",
  "url": "https://platform.claude.com/user-profiles/enrollment/M3J0bGJxZ2ppMnptbnB1"
}
```